**Worked example: a day-long refactor in Claude Code 2.1.228**

A developer ran one long interactive session on Claude Code 2.1.228 (released August 11, 2026), working in fullscreen mode and following along from a phone through Remote Control. Four changes from that month affected the session.

By afternoon the session had spawned more than 200 subagents in total. Earlier versions capped spawns at 200 per session and refused new agents after that, but 2.1.224 (August 7, 2026) had removed the cap. Concurrency and depth limits still applied, so only the running total was unrestricted.

The conversation went through compaction several times. When the developer scrolled up to find a decision from the morning, it was still there: since 2.1.224, fullscreen mode kept the full pre-compaction history in scrollback across repeated compactions. Before that release it kept only the most recent interval.

On the phone, each compaction showed progress and then a post-compaction boundary, where attached web and mobile clients had previously seen a silent pause. Running `/clear` in the terminal reset the attached client too. When the connection failed, a persistent indicator gave details and a reconnect shortcut in place of a lone 8-second toast. After a `/resume` produced a fresh session, Remote Control archived the stale server session. All of these Remote Control changes arrived in 2.1.224.

Late in the day, the Write tool replaced an existing file that had not been read during the session. Version 2.1.228 allowed this for newer models, aligning Write with the Edit tool's rules. With an older model, the file would have had to be read first.